**What operations exist for a single RBAC Group's Claude Code managed settings, and does deleting them have side effects?**

The Claude API's beta Organization endpoints give each RBAC Group (role-based access control group) one path that takes three methods:

```
GET    /v1/organizations/claude_code/managed_settings/rbac_groups/{rbac_group_id}
POST   /v1/organizations/claude_code/managed_settings/rbac_groups/{rbac_group_id}
DELETE /v1/organizations/claude_code/managed_settings/rbac_groups/{rbac_group_id}
```

`GET` retrieves the group's Claude Code managed settings. `POST` creates them or replaces them. `DELETE` deletes them and has one further effect: it removes the group from `rbac_group_order`, the organization's RBAC Group order for these settings.